`tunnel-client` already has an `environment` key in the `docker-compose.yaml` of a Claude Enterprise MCP tunnel, while `setup` needs one added. To use a forward proxy, put the proxy's address under that key in both services:

```yaml
environment:
  HTTPS_PROXY: http://proxy.example.corp:3128
```

Skip `setup` if you deleted that service in order to use your own server certificate. In that case the line goes in `tunnel-client` alone.